Before leaving on a two-week holiday, Diego, the only backend developer at a furniture retailer, wonders whether his daily error report will stop once its login token runs out. He uses the Sentry triage quickstart for Claude Managed Agents from anthropics/claude-quickstarts.

An expired access token alone does not need him. The credential in the Anthropic vault holds two things for Sentry's hosted MCP server: an access token and a refresh token. Before a session connects, Anthropic re-resolves the credential. If the access token has expired, Anthropic exchanges the refresh token at the token endpoint recorded in the credential.

No user action is involved as long as that exchange succeeds. The condition matters: if the grant is revoked in Sentry, the upstream Sentry session lapses, or the refresh token is rejected while Diego is away, someone has to authorize again.